**What changed about `web_fetch` between 0.18.0 and 0.20.0 of self-hosted Claude Managed Agents? Some fetches get refused, and the inference bill looks different.**

Two things changed, and they match your two symptoms.

First, `web_fetch` in 0.20.0 fetches only URLs that come from certain sources and refuses others. A URL that appears in a system prompt is one that comes from elsewhere. Send such a URL in a user message instead.

Second, fetches became more expensive. Every `web_fetch` call makes one extra model request, and your inference provider bills for it. An agent that fetches ten pages therefore causes ten additional model requests, so account for that when you estimate spending after the upgrade.